**Pilot's over and the plugin is `required` org-wide, so why is my pilot group still on `available`?**

*I used the Claude Enterprise Plugins API and figured the stronger setting would win.*

Settings don't combine that way. For a group's members, the group's installation setting replaces the organization-wide value; it isn't added on top. A leftover group setting of `available` therefore keeps those members on `available`, even after the organization-wide value becomes `required`.

End a pilot in this order: set the organization-wide value first, then remove the group's setting so the group follows the organization again. The removal call is:

```
DELETE /v1/organizations/plugins/{plugin_id}/installation_settings/{target}
```

Use the group's ID, which starts with `rbac_group_`, as `{target}`.